**Checking whether a Claude API key expires**

A `null` expiry means an API key never expires; otherwise the expiry moment is given as an RFC 3339 datetime string. The time the key was created uses the same RFC 3339 format. On the Claude API's `APIKey` object, such as the one returned by Disable API Key, the expiry lives in `expires_at` and the creation time in `created_at`.